# Worked example: Okta sign-in to an Amazon Bedrock proxy from Claude Desktop on 3P

A company runs a proxy at `https://bedrock-proxy.example.corp` that validates Okta tokens and forwards inference to Amazon Bedrock. Its administrator wants employees to sign in to Claude Desktop on 3P (Claude Desktop on third-party inference) with Okta. The fitting approach is identity provider sign-in, available in Claude Desktop 2.7032.0 or later for OpenID Connect providers such as Okta or Microsoft Entra ID.

The administrator turns it on by setting `inferenceCredentialKind` to `external-idp`. In the in-app configuration window, the same choice is **Credential kind** set to **Identity provider sign-in (OIDC)**. The macOS `.mobileconfig` payload is:

```xml
<key>inferenceProvider</key>
<string>bedrock</string>
<key>inferenceBedrockRegion</key>
<string>us-west-2</string>
<key>inferenceBedrockBaseUrl</key>
<string>https://bedrock-proxy.example.corp</string>
<key>inferenceCredentialKind</key>
<string>external-idp</string>
<key>inferenceIdpOidc</key>
<string>{"issuer":"https://YOUR_ORG.okta.com","clientId":"YOUR_CLIENT_ID","redirectPort":53180}</string>
<key>inferenceModels</key>
<string>["us.anthropic.claude-sonnet-5"]</string>
```

The final key matters because the app performs no model discovery with this credential kind. Model IDs have to be written out in `inferenceModels`, and this company lists `us.anthropic.claude-sonnet-5`.

An employee's request then travels in three stages. First, the employee signs in with Okta. Second, Claude Desktop attaches that employee's token as `Authorization: Bearer` to every inference request and sends it to the proxy named in `inferenceBedrockBaseUrl`. Third, the proxy calls Amazon Bedrock using AWS credentials of its own.

When the employee starts a Claude Code session from the app, that session takes the same route. It uses the same proxy URL and receives the same token, as `AWS_BEARER_TOKEN_BEDROCK`.